**Testing sequence for a custom Claude skill**

Testing a custom skill, a folder of instructions that Claude loads when a task matches the skill's description, follows a recommended order of five stages:

1. Check the skill's files before uploading.
2. Try the skill in Claude Code, if you have it.
3. Upload the skill.
4. Confirm that Claude loads it.
5. Measure whether it improves Claude's output.

The second stage applies only to people who use Claude Code. The first two stages both come ahead of the upload.